**Q: I'm parsing tool calls from the Claude Messages API. How do I recognize a request for the cursor's position, and can I tell who made the call?**

Such a call is a `ComputerCursorPositionToolUseBlock`, with these fields:

- `type`: `"tool_use"`
- `name`: `"cursor_position"`
- `toolset_name`: `"computer"`
- `id`: a string matching `^[a-zA-Z0-9_-]+$`, so letters, digits, underscores and hyphens only
- `input`: a `ComputerCursorPositionInput`, which gets the cursor's current (x, y) pixel coordinate
- `caller`: a `ToolUseCaller`

The `caller` field answers your second question. It says which party invoked the tool call: the model directly, or a server tool acting on the model's behalf.